**EFS transcripts role: does every session get write and delete?**

*One role both writes and deletes transcripts. Does each session hold both powers?*

It doesn't. In the Enterprise Frontier Safeguards (EFS) CloudFormation template for a customer-held Amazon S3 bucket, the transcripts role (`anthropic-efs-${RoleDigest}-transcripts`) ties each S3 grant to a source identity, the label that names a session's purpose. Each S3 statement checks `aws:SourceIdentity`:

| Source identity | What the session can do |
|---|---|
| `anthropic-efs-transcripts` | Write under `transcripts/` |
| `anthropic-efs-transcripts-removal` | List versions (`s3:ListBucketVersions`) and permanently delete them (`s3:DeleteObjectVersion`) under `transcripts/` |
| `anthropic-efs-transcripts-check` | Write, list and delete setup-check probes, limited to `transcripts/test-setup/` |

A writing session therefore has no delete grant, and a removal session has no write grant.